Further reads, in the portfolio-rebalance-review drift-analysis template of Anthropic's Claude for Financial Advisors plugin, holds only the reads the advisor accepted. Each is presented as the analytics platform's own finding, never Claude's. There are three possible lines: thematic / factor exposure, concentration & flagged issues, and wealth projection. Fund-health flags returned by the concentration read go on the Fund health line under Current Allocation instead. The wealth projection gives the platform's percentile bands, nominal and real, as a hypothetical range simulated from forward assumptions, not a forecast or a plan result.